To tune his screening rules, a developer at a landscaping company hopes to pull last month's screened prompts back out of the system that sent them to his service. He also assumes blocked messages vanish from employees' chats.

Both assumptions are wrong for Inference hooks, the Claude Enterprise feature that sends governed prompts to an organization's AI security server for an allow or deny verdict. The Inference hooks system doesn't keep its own copy of prompt or response content. It stores only the hook configuration and metadata about hook activity, such as verdicts, timestamps and request identifiers.

Storage by the Claude product is a separate matter. The product in use stores prompts and responses under its own data retention rules, whether or not hooks are on. On claude.ai, for example, a message that a hook blocks stays in the conversation.